A developer runs an insurance-quote assistant with many tools and a desktop-control capability that loads only when needed. To cut repeated processing, she plans to put her cache marker on the last item in `tools`, which happens to be the desktop entry.

That entry is `computer_toolset_20260801`, a client toolset on the Claude API: one declaration covering several member tools. Its members use `defer_loading`, which keeps them out of the initial system prompt until tool search loads them. Deferred definitions are not part of the cached prefix, so `cache_control` should not go on a toolset entry whose members defer.

She moves the prompt-cache breakpoint, `"cache_control": { "type": "ephemeral" }`, to a tool that is not deferred, such as her always-loaded quote lookup tool. The same placement rule holds for `browser_toolset_20260801` when its members defer.